A tax-preparation app expects its busiest week of the year, when thousands of users will ask Claude to explain form fields. The backend developer has to decide how fast her job queue may send requests to the Claude API. The only numbers she has come from a teammate's old chat message, and she does not trust them.

The Rate Limits tab in the Developer Console shows current API rate limits, the caps on how quickly the API may be used. It was added on June 27, 2024, and is at `console.anthropic.com/settings/limits`. She can read the limits there and size the queue to match. For the Messages API, the November 20, 2024 update replaced the single tokens per minute limit with separate input and output tokens per minute limits, so she should plan for both.